Claude Managed Agents, Anthropic's configurable agent harness, is a beta feature whose beta header value is `managed-agents-2026-04-01`. The SDK and the `ant` CLI add the header automatically. Raw HTTP requests to a Managed Agents endpoint include it explicitly:

```
anthropic-beta: managed-agents-2026-04-01
```

When the documentation page for a particular feature gives different header instructions, those instructions take precedence.